Denise directs a small food bank where every week brings the same complaint: the paperwork eats the hours meant for clients. She knows several processes are broken but cannot say where to begin fixing them.

The Claude Academy use case called "Workflow improvement planner" fits this problem. It is listed under Operations, runs in Claude.ai, and takes about 15 minutes. In it, Claude helps nonprofits define their workflow challenges, turn process pain points into structured improvement plans, and design AI-powered solutions that save time and increase capacity.

Denise starts by asking Claude in Claude.ai for an artifact, in this case a fill-in planning template, that questions her about one process she wants to improve. Her answers become the basis for a solution that Claude designs with her afterwards.